**Q: A few of our users are seeing a "Low disk space" message in Claude Desktop. What triggers it, and which config key turns it off?**

No key turns it off. Claude Desktop on third-party (3P) shows the **Low disk space** notice when the disk that holds the application-data directory has less than 10 GB free. Users can click **Manage storage** in the notice to open the **Storage** window, which shows how much disk space Claude uses on the device and lets them free up space that their own sessions use, except for pinned sessions.

Administrators can't hide the **Low disk space** notice or the **Storage** window with a configuration key. Users can't undo the deletions that they make in that window.